An owner of a Claude Enterprise organization at a logistics company hears from a dispatcher that Claude has stopped working for him. The owner's first draft to Anthropic support reads only "One of my users has a problem," which invites an extra round of questions. When reporting an issue on someone else's behalf, the first message should already contain three things: the affected person's work email address, any error messages or screenshots, and when the issue started. A better opening would name the dispatcher's work address, paste the exact error text with a screenshot, and say that the trouble began Monday morning. Supplying these details up front spares the back-and-forth.